The operations lead at a small engineering firm registered with various agencies some time ago and assumes the paperwork is settled. A colleague asks whether any of it runs out.

Much of it does. The grant-rfp-writer skill in Anthropic's Small Business plugin warns that fields that expire will silently disqualify a grant or bid submission if nobody watches them. It lists five:

- **SAM.gov registration:** it renews annually, and lapses are common.
- **State charity registrations:** these are annual, per state.
- **Insurance certificates:** these are annual.
- **Audit:** funders date-check the most recent one.
- **Certifications:** 8(a) has a nine-year term, and HUBZone requires recertification.

These items belong to the skill's organization profile, which every later step reads, so keeping it current matters. The skill's remedy is to put each expiry on the calendar with at least 60 days of lead time.